**I run operations at a small charity and saw the Claude Academy workflow improvement planner. Do I just describe my problem once and get a fix back?**

No. The Workflow improvement planner use case in Claude.ai runs in three stages. First, you ask Claude to create an artifact that serves as a planning template, with questions about the process you want to improve. Second, you work through that template thoughtfully and record your workflow challenge in it. Third, you bring the completed template back to Claude, which uses your answers to design a solution that fits your nonprofit's needs and constraints. The template exists so that you capture all the important context before any solution design begins.